`/claude-api latency-optimize` trusts neither memory nor its own guide for Claude API facts that can change: availability, parameters, headers, limits and prices. The claude-api skill's latency workflow takes them from a page fetched in the current session. To find the page, each lever (a technique for shortening the wait) names its row in the skill's list of live sources. When the fetched page and the guide disagree, the fetched page wins.